On Friday afternoon, a policy analyst at a transit agency still owes her director a progress note, a set of slides and one digestible report drawn from a stack of studies. She wants to know whether an AI tool suits this kind of job.

Anthropic names all three chores in its article on May 2026 usage, "How people are using Claude Cowork." It says that since launching in January, Claude Cowork has become an especially potent tool for "knowledge work," meaning work focused on the creation and exchange of information. Its examples are drafting a status update, building a slide deck and condensing reams of research into a single report. Anthropic describes these tasks as not necessarily the hallmark of a specific role. In its account, they are the connective work around a role that moves projects forward and keeps businesses running.